**User-installed or automatic: rolling out the Salesforce plugin**

By default, each Claude Desktop user installs the Salesforce plugin once, because a marketplace entry with ref `claude-prod-ga` and no installation preference remains **available**. An admin who wants the plugin on all devices with nothing for users to install makes two changes to the marketplace entry. The ref becomes a full commit SHA of 40 characters, which is required, and the installation preference becomes `auto_install`.